The **Tool Versions** setting, located in the web interface sidebar of Anthropic's computer use reference implementation (`computer-use-demo`), is where `computer_toolset_20260801` gets selected. The order matters: a model that supports the toolset is chosen first, and the toolset is picked afterward. Not every computer use model qualifies. Claude Opus 4.7, Claude Opus 4.6, Claude Sonnet 4.6 and Claude Opus 4.5 support computer use only through `computer_20251124`, an earlier tool version that requires a beta header.